# On-call runbook for an organization limited to billing customers

Use this runbook if Anthropic has limited your organization to billing customers. Such an organization can't pay for its own Claude API requests, so each one must be paid by a customer through linked billing, a feature of the Claude Platform OAuth beta.

**Don't use the usual fallback.** Other platforms can serve a refused customer by resending with `bill_to: "self"` in `billing_policy`. For a limited organization, that doesn't work. The answer to 403 `linked_billing_required` is a request that the customer pays for.

**When `linked_billing_required` appears, check in this order:**

1. *Does the request bill a customer?* It needs `bill_to: "user_profile"` in `billing_policy`, or a customer's access token. Requests that send `billing_policy` need the beta header `user-profiles-billing-2026-10-01`.
2. *Whose organization is the user profile linked to?* A link to the organization that owns your app works only while the app's status is **Testing**. Bill a customer's profile instead.
3. *What is the profile's `access_type`?* If it isn't `passthrough`, update the profile with `"access_type": "passthrough"`. Allow about 10 minutes for the change to take effect before retesting.

**If the corrected request gets 403 `user_profile_not_billable`,** a **Linked** label doesn't settle the matter. With operator-only authentication turned off, your app's operator service account can't bill the customer alone. Send the customer's own access token, and refresh the OAuth tokens first if it has expired. Also confirm that the credential is valid and ask how the customer's organization pays.

**Escalate** when the customer shows as **Linked** and the request is correct. Give a refused request's ID to Anthropic support, or to your Anthropic account team if you have one.